A former town councillor drafts a letter asking Anthropic to list every sentence about him in the data behind Claude. He expects something like a search report in return.

Anthropic accepts privacy rights requests relating to its training data, but there are limitations on its ability to identify information about a specific individual in that data. Two reasons explain this. Personal data collected incidentally is not linked to a specific person. Also, models do not store text like a database, and after training they neither access nor pull from the original training data. The councillor should expect those limits on any such list. If his concern is an actual Claude response that includes his personal data, he can contact Anthropic with relevant detail, such as screenshots, the prompt used or the URLs referenced.